**My Claude Managed Agents agent is asking for approval to open `.env`. I want to refuse but point it at the sample file. Can a single event do both?**

Yes. Reply with a `user.tool_confirmation` event that denies the call and carries a `deny_message`:

```json
{ "type": "user.tool_confirmation", "tool_use_id": "sevt_def456", "result": "deny", "deny_message": "Read .env.example instead" }
```

The agent receives that text as the result of the rejected tool call, which lets it adjust its approach. The field is optional, so a deny without it is valid too. `tool_use_id` holds the `sevt_...` event ID of the call that is waiting, and the confirmation is accepted only when that event's `evaluated_permission` is `"ask"`.